**Q: This is driving me crazy. My little curl test against our LLM gateway works every time, but real Claude Code sessions come back with 403. What's different?**

Check whether a web application firewall (WAF) sits in front of the gateway and inspects request bodies. Claude Code prompts carry source code and XML-style tags, and that content matches cross-site-scripting body rules. The WAF therefore returns `403` on real sessions, while short test requests like yours pass.

The fix is one of the requirements for any LLM gateway serving Claude Code: exempt the gateway's path from request-body WAF inspection. A passing minimal request doesn't show that the exemption is in place, so also run Claude Code itself through the gateway before distributing the configuration.